Telling a built-in RBAC (role-based access control) Role from a custom one calls for checking each case explicitly, since more values of `type` may be added and a role that is not `built_in` cannot be assumed to be `custom`. The two cases defined so far are the nested attributes `source.built_in` and `source.custom`. Both sit under the read-only `source` attribute that the Anthropic Terraform provider's `anthropic_rbac_role` data source returns.